**Worked example: keeping a contact book with Inkbox**

A user has connected an AI assistant to Inkbox, the Claude marketplace plugin that gives an assistant its own communication channels, and wants it to keep track of the people that it corresponds with. Inkbox's listing says that the assistant maintains a contact book and notes that carry context between conversations. The steps below match each request to the tool whose name fits it.

1. The user asks the assistant to load an existing set of contacts held as vCards. The import tool is `inkbox_contacts_vcard_import`.
2. The user asks who is now in the book. `inkbox_contacts_list` is named for listing contacts, and `inkbox_contact_rules_list` for listing contact rules.
3. A new correspondent is missing. After checking with `inkbox_contact_lookup`, the assistant can add the person with `inkbox_contact_create`.
4. In a later conversation the user reports a changed detail. `inkbox_contact_get` and `inkbox_contact_update` fit retrieving and correcting the entry, and `inkbox_contact_delete` fits removing one.
5. The user wants a copy of the book, which calls for `inkbox_contacts_vcard_export`.

All five steps start from something the user asks for or reports, and that reflects how the connector is described. According to the listing, the assistant acts only when asked. Between these requests Inkbox does not watch the inbox in the background, wake the model, or send anything on its own. All five steps also touch the data of one identity only, the one that the user chose when connecting.